**User closed the tab mid-enrollment. Do I need to issue another link?**

*They opened the Verification Portal link for their user profile, got pulled into a meeting, and closed it. If I make a second link, what happens to the first?*

Check `expires_at` first. Until that time, about an hour after creation, the same enrollment link can be opened again, so they may be able to reuse it. Once it has expired, create a new one.

Every create call on the Claude API returns a fresh link, and issuing it leaves earlier links valid. The first link keeps working until its own expiry, so you can't revoke a link by generating a replacement.